**Q: What does the payroll-prep skill actually do?**

Payroll-prep is one of the skills in Anthropic's small-business plugin, published in the GitHub repository anthropics/knowledge-work-plugins. Its job is to get payroll ready to run without anyone getting shorted. It pulls timesheets from Gusto, from QuickBooks Payroll, or from a spreadsheet the owner uploads. It then totals regular, overtime and PTO (paid time off) hours for each person and stages the run. Staging means the run is laid out for the business owner to approve line by line before a dollar moves. The plugin assists with small business workflows but does not provide financial, tax, legal or HR advice, and the owner should review its outputs before use.